**Q: So I found a competitor's listing that I really admire. If I paste the link, Competitor Shop Tracker for Etsy will help me copy it for my own shop, won't it?**

Copying isn't what it is described as doing. The relevant skill, or named task, in this Claude marketplace plugin is `study-one-listing`, and the plugin's description says that it tells the seller what they can learn "without copying". The skill looks closely at one public Etsy listing, covering its title, tags, price, details and options. You are right about how to start: `study-one-listing` is meant for when a seller sends a competitor's listing link. What it offers in return is an account of what you can learn from that listing.